A release manager asked her administrator to allow every GitHub tool, yet merging a pull request through Claude still isn't pre-approved. The administrator had used a single catch-all rule.

For the GitHub connector in Claude Desktop on 3P (third-party), a `"*"` or wildcard `allow` in `toolPolicy` does not cover seven tools:

- `merge_pull_request`
- `push_files`
- `create_or_update_file`
- `delete_file`
- `actions_run_trigger`
- `pull_request_review_write`
- `delete_repository`

An `allow` by tool name does cover them, provided it is set by MDM (device management), a server that MDM names, or the Admin Console. To give the release manager what she asked for, the administrator allows `merge_pull_request` by name in the `managedMcpServers` GitHub entry and delivers it through one of those three channels.